**Slow after the coffee break**

Hana, a paralegal, uses an in-house tool to question a long case file. Answers begin quickly while she works steadily, but after she steps away for ten minutes the next one lags. She asks the tool's developer whether something is broken.

Nothing is. The tool uses prompt caching on the Claude API, which stores the prefix (the repeated start of the prompt, here the case file) so it isn't reprocessed. A cache entry lives five minutes by default and is refreshed each time it is read. Questions a few minutes apart keep it alive. The first request after more than five minutes of downtime pays for a cold prefix, meaning the model processes it all again.

The developer has two remedies for such gaps: pre-warm the cache on a timer inside its lifetime, or use a one-hour cache.